**Q: What fields are in the Claude API's response object for removing a service account from a workspace?**

That object is `ServiceAccountRemoveResponse`, and it has three fields:

- `type` has the value `"service_account_workspace_member_deleted"`, which is also its default.
- `service_account_id` is a string holding the ID of the service account named in the delete request.
- `workspace_id` is a string holding the ID of the workspace named in the delete request.

The removal itself is done with the Delete Service Account Workspace Member endpoint, `DELETE /v1/organizations/workspaces/{workspace_id}/service_accounts/{service_account_id}`, which requires an OAuth access token with the `org:admin` scope and does not accept Admin API keys.